**Q: I have a blank template with tabs for income, balance sheet and cash flow. Which part of Claude's Model Builder plugin would fill it in?**

That job belongs to the `3-statement-model` skill. Within the Model Builder plugin in the Claude marketplace, this skill completes, populates and fills out 3-statement financial model templates. The three statements are the Income Statement, the Balance Sheet and the Cash Flow Statement, which match the tabs you describe. The skill's description says to use it when asked to fill out model templates, so a request to populate your existing template is the kind of request that `3-statement-model` is meant for.